# Code review: reading the Delete Invite response in Python

A pull request added a Python helper that logs the outcome after a pending invite is deleted through the Claude API endpoint `DELETE /v1/organizations/invites/{invite_id}`. The argument `body` is the parsed JSON of a successful response.

```python
def log_deletion(body):
    print("Deleted invite", body["id"])
```

The test fixture in the same pull request was this HTTP 200 body:

```json
{
  "id": "invite_015gWxCN9Hfg2QhZwTK7Mdeu",
  "invite_id": "invite_015gWxCN9Hfg2QhZwTK7Mdeu",
  "type": "invite_deleted"
}
```

**Reviewer:** The function prints the right value, but it reads a deprecated field. In the Delete Invite response, `id` is deprecated in favor of `invite_id`. Please switch.

**Author:** Could the logged value change if I do?

**Reviewer:** No. `id` always holds the same value as `invite_id`, as your fixture shows, so the output stays identical. I would also check `type`. A successful Delete Invite call returns three fields, `type`, `invite_id` and `id`, and `type` is always `"invite_deleted"` for Invites. Testing for that value catches the case where some other object gets passed to this helper by mistake.

The revised version:

```python
def log_deletion(body):
    if body.get("type") != "invite_deleted":
        raise ValueError("Not a Delete Invite response")
    print("Deleted invite", body["invite_id"])
```

**Reviewer:** Approved. Run against the fixture, it prints `Deleted invite invite_015gWxCN9Hfg2QhZwTK7Mdeu`.